**Support ticket: a 400 error on the turn where a help-desk bot escalates**

**Reported.** A help-desk bot on Claude Sonnet 5.5 answers routine questions without trouble. When a question is hard, the application raises effort for that turn, and the Messages API returns a 400 error. Effort (`output_config.effort`) is the level that sets how many tokens the model spends. The opening request, in Python:

```python
client = anthropic.Anthropic()

response = client.messages.create(
    model="claude-sonnet-5-5",
    max_tokens=4096,
    thinking={"type": "between_tools"},
    output_config={"effort": "low"},
    messages=[{"role": "user", "content": "How do I reset my password?"}],
)
```

**Finding.** This request is valid. `low` and `medium` are the starting levels for chat and other latency-sensitive work on Claude Sonnet 5.5. `between_tools`, rather than `"disabled"`, is how this model is told to answer without thinking first, and it works at `low`, `medium` and `high`. The failure comes later: under `between_tools` the level is locked, and a per-message `output_config.effort` with another value is rejected.

**Options given.**

- Keep `between_tools` and hold one level for the whole conversation.
- Switch to adaptive thinking, the default mode, and send a per-message `output_config` on the turns that need a change. This preserves the prompt cache and requires a platform that supports per-message effort.

**Follow-up.** The levels had been copied from the bot's Claude Sonnet 5 version. Claude Sonnet 5.5 calibrates its five levels differently, so the same name gives a different amount of thinking, and the team should run a new effort sweep on its evals. `high`, the Claude API default, is the starting point only for work that is neither agentic nor latency-sensitive.